Counting Zoom Video SDK minutes while sessions are happening requires knowing four moments: when a session starts, when it ends, when a participant joins and when one leaves. These correspond to the events `session.started`, `session.ended`, `session.participant_joined` and `session.participant_left`. The real-time method of the Zoom plugin's billing-minutes guide, in anthropics/knowledge-work-plugins, receives them all at one Express route, `app.post('/webhook', ...)`, which dispatches with a `switch` and finishes by answering 200:

```javascript
res.status(200).send();
```